**Weekly reset (Claude limit reset type)**

A weekly reset is one of three kinds of limit reset, the usage-restoring offer given occasionally to eligible Claude plans. It acts on the weekly usage limit and brings that limit back to full right away. The regular weekly schedule is unaffected, so weekly limits still reset on their usual day and time. The five-hour reset and the Fable limit reset are the other two kinds.